"Newer model, lower threshold" was the rule of thumb in a translation agency's internal notes. Its glossary prompt of about 3K tokens was being reused on Claude Sonnet 4.6, but a trial on Claude Opus 4.6 reused nothing and raised no error.

The minimum cacheable prefix for Claude prompt caching is not monotonic across generations. It is 512 tokens on the newest models, but 4096 on Opus 4.6, Opus 4.5 and Haiku 4.5. A 3K-token prompt caches on Claude Opus 5, Opus 4.8 and Sonnet 4.6, and silently won't on Opus 4.6 or Haiku 4.5.

The effect also runs the other way. Claude Opus 5 halves the Opus 4.8 minimum from 1024 to 512 tokens, so the agency's shorter 800-token prompt, too short on Opus 4.8, creates cache entries on Opus 5 with no code change.